Voice on Claude Opus 4.8 starts from a baseline that is direct and opinionated, uses minimal validation-forward phrasing (wording that leads by affirming the user), and is sparing with emoji. Long-form prose style might shift with any new model. If your product relies on a specific voice, re-evaluate its style prompts against this baseline when you move to Claude Opus 4.8.